Setting `dispatcher.retentionDays` (Kubernetes) or `CMA_SANDBOX_WORKSPACE_KEEP` (Docker Compose) to `0` turns off idle cleanup in self-hosted Claude Managed Agents. Idle cleanup is the deletion of a session's `/workspace` files after a set idle time. For a rollback, write down the new release's value first, then put `0` in both the old and the new release's files. On Kubernetes, edit only the sandbox values files, old and new, that already set `dispatcher.retentionDays`.